The on-call engineer for a car-rental chatbot on Claude Opus 5.6 finds three kinds of rejected request after a release that added single-reply notes, and wants to know where each fault sits.

```text
messages.3: a turn-scoped system message supports text blocks only (clear_at: 'next_user_message')
messages.3: output_config is not permitted on a turn-scoped system message (clear_at: 'next_user_message')
messages.3.content.0: cache_control is not permitted on a turn-scoped system message (clear_at: 'next_user_message')
```

All three come from turn-scoped system messages, the Messages API beta (header value `mid-conversation-system-clear-at-2026-08-21`) for system text that renders until the next user message. Each names something such a message cannot carry. The first two paths identify the whole message, while the third identifies the individual block holding the cache breakpoint.

Tool-change blocks and `output_config` move to a separate system message without `clear_at`. The `cache_control` marker moves to the last block of the user turn before the note.